**`javascript_exec`: enabling it and reading its result**

`javascript_exec` runs the string in `text` as JavaScript in the page context. What comes back is the value of the last expression, delivered as text; `tab_id` is optional and defaults to the active tab. As one of four members of the Claude API's browser use tool that are disabled by default, it should remain disabled unless you need it. The script executes in your application's browser, not on Anthropic's side. To offer it to Claude:

```json
{
  "type": "browser_toolset_20260801",
  "configs": { "javascript_exec": { "enabled": true } }
}
```